# Alerting rules for a scheduled transcript export on the Claude Compliance API

A scheduled job that reads session transcripts from the Claude Compliance API meets three 404 messages, all typed `not_found_error`. These rules say when the job should proceed by itself and when a person should be told. Local sessions run on users' machines, and remote sessions run in the cloud.

**No alert: a remote session is still starting.** If `GET /v1/compliance/apps/sessions/remote/{session_id}/messages` returns `Remote session not found.`, look up the session's `status` with `GET /v1/compliance/apps/sessions/remote`. A `pending` session has no transcript yet, so the job retries after the status changes.

**No alert: one local session is gone.** After `Local session not found.`, the job consults `GET /v1/compliance/apps/sessions/local`. An ID missing from that list has no retrievable transcript and leaves the queue.

**Alert only on persistence: the local endpoints are unavailable.** When every call, the list included, returns `Local sessions are not available.`, the endpoints are unavailable to the parent organization, whatever ID was sent. The job keeps its queue and retries on the next scheduled run, because the condition can be temporary.

The two local cases share a status and type, so this Python helper reads the message of the parsed error body:

```python
def local_endpoints_unavailable(status, body):
    error = body["error"]
    return (
        status == 404
        and error["type"] == "not_found_error"
        and error["message"] == "Local sessions are not available."
    )
```

Messages might be reworded over time, so the string belongs in one place. The alert text should not suggest replacing a key, adding a scope, or changing a setting, since no customer-side change affects this response. It should carry the `request-id` response header value and direct the reader to the organization's Anthropic representative.